None of the engineering workstations at Olga's manufacturing plant can reach a git host outside the network, though all of them mount a common file share. She still wants everyone to have the same Claude Code plugins.

For a fleet with no outbound git access, three pieces work together:

1. A plugin seed, which is a plugins directory populated at build time. `CLAUDE_CODE_PLUGIN_SEED_DIR` points to it, and Claude Code loads from it without cloning.
2. Marketplace (plugin catalog) sources of type `directory` or `file`, located on the shared mount.
3. The environment variable `CLAUDE_CODE_DISABLE_NONESSENTIAL_TRAFFIC=1`.

The third setting has a side effect that Olga should plan for: it turns off plugin auto-update as well. She also sets `enabledPlugins` for each seed plugin, because seed plugins aren't enabled on their own.